**Writing the rollback plan for an `axt-verify` upgrade. What has to be backed up, and when?**

Copy the `--state` file before the newer release runs for the first time. `axt-verify`, Anthropic's open-source verifier for the Access Transparency transparency log (in beta), saves its checkpoint and progress in that file, and the next run starts from it.

If you return to the earlier release, give it that copy. Never hand it a state file that a newer release has saved: the earlier release would report every event that was waiting for a checkpoint as a verification failure. Bear in mind that a release which doesn't rebuild the leaf version your log now writes also fails those events, with exit status `1`.